**What's the migration procedure for bringing pre-existing organization webhook endpoints under a newly active customer-managed key? And how do I verify it afterward?**

Send two requests per endpoint, because nothing migrates on its own. With organization webhooks (Claude API beta), an endpoint created before the default workspace's customer-managed encryption key took effect keeps each value under Anthropic's key until a request encrypts it.

```
POST /v1/organizations/webhooks/{webhook_endpoint_id}
POST /v1/organizations/webhooks/{webhook_endpoint_id}/regenerate_signing_secret
```

The update moves `name` and `description`, and the second request moves the signing secret. The old secret stops working at once, so update your receiver right away. You can't verify the result from the endpoint, since no field shows which key protects a value, so keep your own record. Once migrated, the endpoint depends on your key being usable.